**The cert-renew job's inputs and permissions**

The cert-renew job in Anthropic's Helm chart for MCP tunnels (Claude Platform, research preview) replaces the tunnel's server certificate without contacting any API. Its signing authority is the CA already stored in the Kubernetes Secret, and it produces the fresh certificate locally. For permissions it requires only the Kubernetes RBAC granted by the chart. The job is present when the chart was installed with programmatic access, meaning the setup component authenticates through Workload Identity Federation; manually provisioned installs do not have it.